A platform engineer at a logistics company has a dozen developers working in Claude Code every day. She wants a record of those sessions that lives outside the terminal and lands in Langfuse, so she goes looking for a ready-made way to connect the two.

The Claude marketplace lists a plugin for this job, called Langfuse Observability and described as "The Langfuse x Claude Code Observability Plugin". It fits her goal because it does both halves of the work. First, it instruments Claude Code sessions, meaning it adds tracing that records what happens in them, and that tracing is OpenTelemetry-compatible. Second, it sends the resulting trace data to Langfuse.

She can find the plugin at claude.com/marketplace/plugins/langfuse-observability. The tool being traced is Claude Code, and the destination for the traces is Langfuse.